**Q: Do I need a different client or method in Python to try Claude prompt caching, or can my existing call stay?**

Your existing `client.messages.create` call can stay. One way to start is automatic caching, which adds one argument, `cache_control={"type": "ephemeral"}`, to an ordinary request in the Anthropic Python SDK:

```python
client = anthropic.Anthropic()

response = client.messages.create(
    model="claude-opus-5-6",
    max_tokens=1024,
    cache_control={"type": "ephemeral"},
    system="You are a film critic who comments on pacing and dialogue.",
    messages=[
        {"role": "user", "content": "Discuss the pacing of 'Casablanca'."}
    ],
)
print(response.usage.model_dump_json())
```

With that argument at the top level, everything up to and including the last cacheable block is cached, and subsequent requests with the same prefix reuse it. The final line prints the response's usage as JSON.